**Decision guide: can this project use Managed Agents event deltas?**

Event deltas are a feature of Claude Managed Agents that lets a client display the agent's response text as a live preview while the model generates it. Four questions settle whether the feature is open to a given project.

**Is your platform covered?** Event deltas are offered in beta on four platforms: the Claude API, Amazon Bedrock, Claude Platform on AWS, and Claude Models on Google Cloud (Anthropic managed). The status is beta on each of them.

**Can you ship on a beta?** The feature is in beta on every model, so picking a different model does not change its status. Requests need the beta header `managed-agents-2026-04-01`. Beta headers give access to experimental features before they join the standard API.

**Do you depend on zero data retention (ZDR)?** Managed Agents, event deltas included, does not qualify for ZDR. One exception exists: self-hosted Managed Agents under Legacy ZDR. Sessions are stateful resources, and a session's transcript is kept until you delete it.

**Does the workload require HIPAA eligibility?** If so, Managed Agents is ruled out. It is not HIPAA eligible, and that holds for all of its sub-features, so turning previews on or off makes no difference.

The ZDR and HIPAA statuses apply to these endpoints:

- `/v1/agents`
- `/v1/sessions`
- `/v1/environments`

A project on one of the four platforms that accepts beta status and has no conflict with these data handling terms can opt in by adding the `event_deltas[]` query parameter to a session stream or a session thread stream.